# Decision guide: strip, redact, refuse or block in the self-hosted Agent Proxy

Several environment variables restrict what the self-hosted Agent Proxy for Claude Code passes along or accepts. Each one answers a different need.

| You want to | Set |
| :- | :- |
| Remove a request header before the request is forwarded | `SELF_HOSTED_AGENT_PROXY_STRIP_HEADERS` |
| Hide a header's value from Anthropic's checks | `SELF_HOSTED_AGENT_PROXY_REDACT_HEADERS` |
| Hide a query parameter's value from Anthropic's checks | `SELF_HOSTED_AGENT_PROXY_REDACT_QUERY_KEYS` |
| Refuse secrets saved on claude.ai | `SELF_HOSTED_AGENT_PROXY_ACCEPT_INLINE_SECRETS=false` |
| Refuse types of cloud call made as the proxy's identity | `SELF_HOSTED_AGENT_PROXY_BLOCK_DANGEROUS_CLOUD_CALLS` |

**Stripping** takes comma-separated names of additional headers, and a name that ends in `*` is a prefix. Use it for user-identifying headers such as `X-Forwarded-User` that a sign-in proxy or load balancer in front adds.

**Redacting** gives Anthropic's checks the text `redacted-by-agent-proxy` where the real value would be. For query parameters this is best-effort. It has a cost: a rule that blocks requests by comparing a value you redacted no longer matches.

**Refusing inline secrets** changes the default of `true`, under which the proxy accepts the secrets and tokens that Anthropic sends from credentials saved in your organization's settings on claude.ai. The proxy's own secrets file is a separate matter, located by `SELF_HOSTED_AGENT_PROXY_SECRETS_FILE`, which has no default.

**Blocking cloud calls** has no default value. It accepts `all` or a comma-separated selection from `secrets`, `credentials`, `compute`, `storage` and `read-only`, and it refuses, on a best-effort basis, calls of those types that sessions make as the proxy's cloud identity. Before choosing `storage` or `all`, consider that they can also refuse S3 and Cloud Storage copies made with other credentials.